An IT administrator at a game studio ships one `managed-mcp.json`, Claude Code's administrator-deployed MCP server file, to everybody. Artists are kept away from the deployment server by a trick: it is left off their `allowedMcpServers` list. The fleet runs an older Claude Code version and an upgrade is scheduled.

That trick stops working in newer versions, and the blocked servers then load without notice:

- From v2.1.259, servers with no `${VAR}` expansion load.
- From v2.1.305, servers with expansion only in `env` load as well.

Before users upgrade from v2.1.304 or earlier, he should find every `managed-mcp.json` server that the `allowedMcpServers` list currently blocks. He then has two fixes to choose from: add those servers to the `deniedMcpServers` list in managed settings, or deploy a separate `managed-mcp.json` file for each user group.